**Claude Fable 5.1 reports `tool_set_changed` right after we return from a fallback, but we never touched tools on that turn. Where is it coming from?**

Look for something that changed at the fallback and stayed changed. If your tool list or system prompt depends on which model answered last, or a fallback banner remains in `system` from then on, Claude Fable 5.1 receives thinking blocks that were minted under the earlier text. Its first turn afterward reports `system_rerendered`, `tool_set_changed` or `tool_schema_changed`, depending on what differs.

The delay is what misleads you. On a downgrade, the older model's turn in between reports only the model drop, because blocks it cannot read are never compared with the history. Keep `system` and `tools` stable, and send mid-conversation notices as appended `role: "system"` messages.